**How do I register my connector's authorization server with my Claude Console OAuth app, and is it a harmless edit?**

Open the app's **Settings** tab, add a redirect URI that points to your authorization server, and click **Save changes**. If one of the registered URIs already points there, you have nothing to add.

The edit isn't always harmless. When the app is live, a new redirect URI can start a review, and that review can limit sign-in to test users. Read the guidance on changing a live app before you save, especially if the same app handles signing in with Claude for your product. This step prepares the app for sign-up from a connector, which is part of the signing in with Claude beta.